**Checking `remote-server.log` to confirm a Claude Desktop SSH time limit**

On a Linux SSH host, the `remote-server.log` files show whether the unattended time limit in `/etc/claude-desktop-ssh/settings.json` is in force. Connect once from Claude Desktop, wait a minute, and then run this as the SSH user in a terminal on the host:

```bash
for log in ~/.claude/remote/run/*/remote-server.log; do echo "$log"; grep '\[Server\].*claude-desktop-ssh/settings.json' "$log" | tail -n 1; done
```

The output holds, for each device that has connected, the last line its remote server logged about the settings file. Disregard any line older than the file. The limit needs Claude Desktop 6.6395.0 or later on each device.